To narrow LogRocket sessions down by user, URL, timeframe or events from inside Claude Code, the tool to use is `find_sessions`. To look at the details of a specific session and see how the user behaved, the tool is `watch_sessions`. Both are among the six tools supplied by the LogRocket plugin for Claude Code.